Rafael leads a data team and has noticed that people sound more optimistic in public channels than in one-on-one meetings. He wants a tracker that takes both into account instead of copying the cheeriest number.

Claude in Claude.ai suits this because, when building a status tracker from connected tools, it reconciles updates from different places into a single view and may adjust figures when they conflict. Claude Academy's Project Hermes example shows such a case. Sarah said "80% done" in Slack but mentioned complexity in her 1-on-1 notes, so Claude set the task to 45% in the tracker. It told the user about the adjustment among its key insights.

Rafael can point Claude at his Slack channel, Drive folder, email and calendar meetings in one prompt. A progress figure in the result may differ from what an owner posted, so he reads Claude's summary for adjustments.